**I thought the Claude button was 40 pixels tall everywhere. Is that an absolute?**

It's conditional. The default measurements of the Claude sign-in and Linked billing buttons apply at the default 14-pixel font size on a page whose root font size is 16 pixels. Under those conditions you get:

- Height: 40 pixels
- Logo: 20 by 20 pixels
- Gap from logo to words: 10 pixels
- Corner radius: 8 pixels
- Padding: 8 pixels above and below, 12 pixels at the sides

The CSS sets `font-size: 0.875rem`, which is 14 pixels at a 16-pixel root, and all five measurements scale with the button's font size. Note that Claude Platform OAuth is a prerelease Beta Service that can change and might not be suitable for production use.